Marcus, a platform engineer, keeps his team's server definitions in one JSON file and his personal ones in another. Before launching Claude Code he runs a small script that merges the two. He also sometimes starts signing in to the wrong server and wants a quick way out.

Claude Code 1.0.73 (August 11, 2025) covered both needs for MCP, the open standard through which Claude Code connects to outside servers. That release made the `--mcp-config` flag accept multiple config files, so the merge script is unnecessary:

```
claude --mcp-config file1.json file2.json
```

The file names simply follow the flag, separated by a space. The same release let users press Esc to cancel an MCP OAuth authentication flow, which is the sign-in step that Marcus wants to abandon when he picks the wrong server.